# Planning memo: our Claude Enterprise spend dashboard and the top-100 ceiling

**Situation.** The dashboard reads `cost_report` from the Claude Enterprise Analytics API. That endpoint, together with `usage_report`, `user_usage_report` and `user_cost_report` under `/v1/organizations/analytics/`, is legacy and still supported. The newer equivalents are `/analytics/usage` and `/analytics/cost` in the Usage and Cost Analytics API, currently in beta.

**Problem.** Each time bucket from `cost_report` or `usage_report` holds no more than its top 100 groups, and our daily breakdown has outgrown that.

**What moving gains.** Any one of these justifies a move, and we need the first:

1. All groups in all time buckets.
2. `actor` or `actor_type` grouped alongside other dimensions, for usage and for cost.
3. Rows ranked across the entire range by a metric we choose, or ordered by time bucket.
4. A single integration that also works for Claude Console organizations.
5. Usage and cost by claude.ai project and project tag, provided the organization has access to project tags.

**Work required.** The parser needs a rewrite. Today it walks buckets from oldest to newest, empty ones included, and `limit` sets the number of buckets. The new endpoints return one row for each combination that has data, ranked by `order_by`. A row carries its own `starting_at` and `ending_at`, its dimensions in `group`, and its metrics in `usage` or `cost`. There, `limit` counts rows.

**Work not required.** We keep the key, the earliest date, the 456-day lookback, the 31-day span, the cursor rules, the organization-level rate limit, `data_refreshed_at`, and the metric, amount and user `actor` fields. Filter and dimension names and values also stay, except `user_ids[]` and the Claude Tag product value. One header gets added, the `analytics-usage-cost-2026-08-24` beta header.